Naming the inputs in a Claude Cowork prompt means telling Claude what material to work from: which folder, which channels, which date range, and which application. It is one of three things a good Cowork prompt does, together with naming the deliverable and adding any specifics or nuances the task requires. The step matters because Cowork is only as good as the context it is pointed at.